**Discarding a turn or rebuilding it: two uses of history takeover**

Taking over message history means changing the beta tool runner's state inside the loop so that it skips its automatic append. What the application supplies in exchange determines the outcome.

*Discarding* suits a cut-off reply. This PHP SDK loop supplies only a bigger limit, so the truncated message vanishes and the turn is retried until an 8192-token ceiling is hit. Parameter keys use the camelCase names that `toolRunner()` accepts.

```php
$runner = $client->beta->messages->toolRunner(
    maxTokens: 1024,
    messages: [['role' => 'user', 'content' => 'Describe the weather in ten port cities.']],
    model: Model::CLAUDE_OPUS_5_6,
    tools: [$getWeather],
    maxIterations: 10,
);

foreach ($runner as $message) {
    if ($message->stopReason === BetaStopReason::MAX_TOKENS->value) {
        $current = $runner->getParams()['maxTokens'];
        if ($current >= 8192) {
            break;
        }
        $runner->setMessagesParams(['maxTokens' => min($current * 2, 8192)]);
    }
}
```

*Rebuilding* suits a turn that should count but needs additions. In a C# SDK loop body, `TryPickToolUse` locates Claude's tool request. Without one, or with a stop reason other than `tool_use`, the body skips ahead with state untouched so that the loop can end normally. Otherwise it executes the tool and pushes the whole turn.

```csharp
var toolUseBlock = message
    .Content.Select(block => block.TryPickToolUse(out var toolUse) ? toolUse : null)
    .FirstOrDefault(toolUse => toolUse is not null);
if (message.StopReason != "tool_use" || toolUseBlock is null) { continue; }

var toolResult = new BetaToolResultBlockParam(toolUseBlock.ID)
{
    Content = await getWeatherTool.ExecuteAsync(toolUseBlock, default),
};

runner.PushMessages(
    new BetaAssistantMessageParam
    {
        Content = new BetaMessageContentParam(JsonSerializer.SerializeToElement(
            message.Content.Select(block => block.Json).ToArray())),
    },
    new BetaUserMessageParam { Content = new List<BetaContentBlockParam> { toolResult } },
    new BetaUserMessageParam { Content = "Please be concise in your response." }
);
```

The assistant turn goes first, the user message carrying the tool result second, and any follow-up last.